**Q: I'm new to Anthropic's Small Business plugin and want to understand what a skill made by its build-agent skill looks like on disk. I assume there's a tests folder next to the main file?**

No, leave that out. The plugin doesn't use a `tests/` directory, and a link to one that doesn't exist is a broken reference. The required layout is defined in the skill authoring reference, `small-business/skills/build-agent/reference/skill_authoring.md`, in the GitHub repository anthropics/knowledge-work-plugins:

```
skills/<name>/
  SKILL.md              required — frontmatter plus numbered steps
  reference/            optional — detail that loads on demand
    <topic>.md
```

`SKILL.md` is the only required piece, holding the frontmatter and the numbered steps. The `reference/` folder is optional and holds one Markdown file per topic, loaded on demand.